**A required `isbn` property, declared in Go**

Suppose a library tool for Claude should accept a mandatory property called `isbn`, described as "The book's ISBN". With the beta tool runner of the Anthropic Go SDK, no JSON schema has to be typed out for it. A struct field expresses the name, the requirement and the description:

```go
type FindBookInput struct {
    ISBN string `json:"isbn" jsonschema:"required,description=The book's ISBN"`
}
```

The schema is generated automatically from the struct, and the mechanism that carries `required` and `description` is the `jsonschema` tag.